Swapping the place where eval results come from requires no change to the code that draws the hillclimb `report.html` in the Claude API skill. The renderer looks only at the state it is given, so two very different harnesses can both feed it, provided each one's data is converted to the hillclimb state schema (v2). That conversion is an adapter's job, and the whole obligation fits in one signature: `adapter.load(path) -> dict`, a path in and a schema-matching dict out.